Rosa runs engineering at a property management company, and her tenant-request agent sends every step to Opus, including simple record lookups. The bill is climbing, and she suspects most steps don't need the strongest model.

Task decomposition on the Claude API fits this. She splits the task into pieces and gives each piece to the cheapest model that can handle it. Planning and judgment tend to warrant a bigger model, while execution is often mechanical enough for Haiku.

The Claude Cookbook's "Cost Optimization on the Claude API" (August 9, 2026) tested the pattern on auto insurance claims. Five Haiku subagents gathered facts, and one Sonnet call made the final decision. That cost roughly 90% less than the Opus baseline, but it scored 9/10, while Opus reading the full manual scored 10/10. Rosa should run her own eval before switching, because the savings came with lost accuracy.